**Which Retrieve a Vault request fits your platform?**

Retrieve a Vault, a beta endpoint of the Claude API, returns one Claude Managed Agents vault (a store of credentials for agents to use during sessions). The URL and the authentication depend on where you reach Claude.

**You call Anthropic directly with an API key.** Use `api.anthropic.com` and send the key as a bearer token:

```bash
curl https://api.anthropic.com/v1/vaults/$VAULT_ID \
    -H 'anthropic-version: 2026-10-21' \
    -H 'anthropic-beta: managed-agents-2026-04-01' \
    -H "Authorization: Bearer $ANTHROPIC_API_KEY"
```

**You use Claude Platform on AWS.** The AWS region is part of the hostname:

```
https://aws-external-anthropic.$AWS_REGION.api.aws/v1/vaults/$VAULT_ID
```

Here curl signs the request with AWS credentials. The signing options are `--aws-sigv4 "aws:amz:$AWS_REGION:aws-external-anthropic"` and `--user "$AWS_ACCESS_KEY_ID:$AWS_SECRET_ACCESS_KEY"`. Anthropic's AWS example also adds headers for the session token and the workspace ID.

**You use Google Cloud (Anthropic managed).** Your project and workspace ID both go into the URL path, ahead of the vault route:

```
https://claude.googleapis.com/v1/projects/$ANTHROPIC_GOOGLE_CLOUD_PROJECT/locations/global/workspaces/$ANTHROPIC_GOOGLE_CLOUD_WORKSPACE_ID/invoke/v1/vaults/$VAULT_ID
```

Authentication is again a bearer token, but gcloud produces it: `-H "Authorization: Bearer $(gcloud auth application-default print-access-token)"`.

**What stays the same.** All three URLs end in `/v1/vaults/$VAULT_ID`. Anthropic's example for each platform also sends `anthropic-version: 2026-10-21` together with `anthropic-beta: managed-agents-2026-04-01`. The choice of platform therefore changes the host, the path prefix and the credentials, while the version and beta values carry over unchanged.